How many copies of the Claude link does the ferry operator actually run? The on-call engineer counts two live clusters, then remembers a stopped standby and a second copy installed on the same server as another one.

All of them count when removing one install from a Claude Enterprise MCP tunnel. The first step is to find out which installs of the tunnel stack share a certificate authority (CA), so print and record the CA fingerprint of every install of the tunnel. Stopped installs belong on the list, and so do installs that share a cluster or host.

Point the command at the right target each time. On Helm, use that install's own name and cluster context. On Docker Compose, work from that install's own deployment directory. An added host uses its first host's CA. The record later decides which CAs must be left unrevoked.